A retailer's adoption dashboard labels every employee with an empty value as "no custom instructions." One manager objects: she saved new instructions for Claude last week, and the dashboard still shows her as having none.

The dashboard reads the Compliance API's user preferences endpoint, `GET /v1/compliance/organizations/{org_uuid}/user_preferences`, which is in beta for Claude Enterprise organizations only. For some members, such as those who started fresh in a domain claim, the endpoint withholds instructions. It treats them as having none, and saving new text later doesn't change that. They are left out of the default response. With `include_unset=true`, they appear with `null` for both `conversation_preferences` and `cowork_global_instructions`.

Nothing in the response separates withheld from never set. A missing member or a `null` doesn't prove that instructions are absent, so the developer should relabel those rows "not set or withheld."